To let Claude run code in a sandbox on Anthropic's infrastructure, a Claude API request needs one short entry in `tools`. A user-defined tool must supply an `input_schema`, but this entry has only a type and a name. In the Python SDK, where `client` is the API client and `messages` is the conversation:

```python
response = client.messages.create(
    model="claude-opus-5-6",
    max_tokens=16000,
    messages=messages,
    tools=[{"type": "code_execution_20260120", "name": "code_execution"}],
)
```

The entry shown turns on the code execution tool.